**Auto-review for Claude Science sessions** is the organization setting that allows auto-review on Team and Enterprise plans, and it is off by default. An Owner turns it on under **Organization settings > Claude Science** (claude.ai/admin-settings/claude-science). Each member can then turn on auto-review, which has Claude check its work after an analysis that ran code, for themselves. Auto-review draws down usage faster for members who turn it on and can increase the organization's spend.